**Four switch scenarios, one status code**

Take a Claude Fable 5.1 conversation with `thinking` blocks, edit an earlier turn, and send it down to Claude Opus 5: the Claude API answers 200. So it does for a plain downgrade, for an upgrade, and for a round trip that returns to the first model. Picking `"drop_block"` or `"error"` for `prefix_mismatch_behavior`, the setting for prefix mismatches, makes no difference here. That is the behavior as of 2026-09-03: switching models does not fail a request.